**Q: QuickDesign CLI: if I attach the photos with `--reference-image`, the prompt doesn't need to mention them, correct?**

No, the prompt needs to name each one. The QuickDesign skill's pre-generation checklist has Claude confirm that all attached references are referred to by their `@ImageN` label in the prompt. These labels follow submission order: the first reference is `@Image1`, the second is `@Image2`, and so on, both for `quickdesign image generate --model nano-banana-2` and for `quickdesign video generate --provider seedance` (Seedance 2.0 reference-to-video). The skill explains that attaching several images doesn't by itself tell the model how to use them, and it offers this explicit wording:

```
"@Image1 holds @Image2 / @Image3 in her right hand."
```